A renewal quote lands on the desk of a finance director at a regional hospital group. The vendor wants more than last year, and he has no way to judge the number except against what his own organization paid before. He wants a comparison with deals that other buyers made.

Tropic, a plugin listed in the Claude marketplace, describes that kind of comparison. According to its listing, connecting Tropic to Claude lets a user benchmark their software and AI pricing against more than $18 billion, written as "$18B+", in verified technology transactions. Benchmarking here means measuring one's own price against those transactions. The figure and the word "verified" are Tropic's own claims. The director would connect it with the listing's "Add to Claude" option, and the tools it lists include `run_price_benchmark`.